The Scribe troubleshooting guide in the partner-built Zoom plugin (anthropics/knowledge-work-plugins) gives three things to check when authentication to Scribe, Zoom's AI Services file transcription product, fails despite correct-looking credentials: the `iss` value, the `exp` window, and the current credential labels in the portal. It also singles out one API response:

```json
{"code":124,"message":"Invalid Access token"}
```

The guide says to treat that response as a real upstream auth failure, not as a transport problem.